**We're setting up a cut-down agent on Claude Managed Agents over raw HTTP. Is there a way to name only the tools we're removing, instead of enumerating everything we keep?**

There is: leave the default on and list the exclusions. On the `agent_toolset_20260401` entry, which provides the built-in toolset, set `"default_config": { "enabled": true }`. Then give `configs`, the per-tool array, one object with `"enabled": false` for each tool to remove. This version takes away `bash` and both web tools:

```json
{
  "type": "agent_toolset_20260401",
  "default_config": { "enabled": true },
  "configs": [
    { "name": "bash", "enabled": false },
    { "name": "web_fetch", "enabled": false },
    { "name": "web_search", "enabled": false }
  ]
}
```

The entry goes in the `tools` array of `POST /v1/agents`, with the beta header `anthropic-beta: managed-agents-2026-04-01`. Tools you don't name stay on.